Felix is an operations assistant for a barber's business, and today's job has nothing to do with haircuts: he needs to look at, and then change, something in the client system that no booking or no-show tool covers. Beauty Salon CRM by MakeBox, a plugin in the Claude marketplace, includes `more-gohighlevel-tools` for requests like his. This component reads or changes any part of GoHighLevel other than salon work, and it can show everything MakeBox is able to do there. GoHighLevel is one of the CRMs the plugin works with through MakeBox. The condition on the component is specific: it is meant for use when no other installed skill fits. Since `salon-bookings` and `salon-no-shows` do not match Felix's task, `more-gohighlevel-tools` is the one that applies.